**More plumbing than product**

A solo developer sells a tool that resizes knitting patterns and redraws their stitch charts. Her repository holds a retry-and-continue loop around the model, a dispatcher that executes tool calls, a container setup for running generated scripts, and a server to host it all. The knitting logic is the smallest folder.

Workloads that need minimal infrastructure are a stated fit for Claude Managed Agents, which is in beta. It removes four things that she built by hand: the agent loop, the tool execution layer, the sandbox and the runtime.

What stays with her is configuration. She creates an agent holding the model, system prompt and tools, creates an environment that uses an Anthropic-managed cloud sandbox, and starts a session for each pattern. If she ever needs fine-grained control over each step again, the Messages API is the option for custom loops.